**Console quickstart or the onboarding command: do they differ in approach?**

*I tried the Console quickstart for Claude Managed Agents last week. A colleague prefers `/claude-api managed-agents-onboard`. Will I have to relearn everything?*

You won't, since both follow the same four-beat arc: describe, agent, environment, session. You say what you want, the agent gets configured, then the environment (its sandbox), and finally a session (a run of the agent).

They also share a philosophy called "value before credentials." You go from an idea to a runnable session design before any authentication is requested. If you expected either path to open by asking for service tokens, neither is designed that way. In the `/claude-api managed-agents-onboard` flow, that request comes at session setup.